When Anthropic's servers search a request's tool definitions on Claude's behalf, the lookup happens in memory on a per-call basis, and nothing from it is kept once the response has been returned. This describes the data handling of the Claude API's tool search tool, the server-side feature for on-demand tool discovery. Its zero data retention (ZDR) status is eligible, although restrictions apply to Covered Models.